**Q: I work on the deal side, not public equities. What kinds of models can Claude build for us, and from what materials?**

Anthropic's guide "The AI investment firm" says deal teams can ask Claude for three kinds: leveraged-buyout models, credit models and cap tables. The inputs are confidential information memorandums, abbreviated CIMs, and data rooms. The guide places this work under the use case of updating and building models in Excel, alongside analyst tasks such as rolling a coverage model forward from the 10-Q. In that use case Claude edits workbooks directly and cites the cells behind each answer it gives.